**Approving purchases and messages call by call**

One assistant turn may hold multiple browser actions, so an approval gate has to operate per call instead of per turn. The actions to gate are the consequential ones and those needing affirmative consent, such as buying something, changing an account, sending a message or agreeing to terms. A person signs off on these before they run. For Claude's browser use tool on the Claude API, the place to implement that gate is the executor, which is the developer's code that dispatches each call to the browser.